# How to Get Video Running in the Zoom Video SDK for Web

These steps follow the singleton hierarchy guide in the Zoom plugin's video-sdk skill, part of Anthropic's knowledge-work-plugins repository. Here `client` is the `VideoClient` from `ZoomVideo.createClient()`, and `stream` is the Stream object that handles media.

**Step 1: Join, then fetch the stream.** The stream exists only after joining. A call to `client.getMediaStream()` made before `await client.join(...)` gives undefined.

```javascript
await client.join(...);
const stream = client.getMediaStream();
```

**Step 2: Confirm support before using optional features.** HD video, virtual backgrounds and video processors (custom effects) each have their own check: `isSupportHDVideo()`, `isSupportVirtualBackground()` and `isSupportVideoProcessor()`.

```javascript
if (stream.isSupportHDVideo()) {
  await stream.startVideo({ hd: true });
}
if (stream.isSupportVirtualBackground()) {
  await stream.updateVirtualBackgroundImage('blur');
}
if (stream.isSupportVideoProcessor()) {
  const processor = await stream.createProcessor(params);
  await stream.addProcessor(processor);
}
```

**Step 3: Control the camera.** On the stream, `startVideo()` turns the camera on, `stopVideo()` turns it off, and `switchCamera(deviceId)` changes to another camera. A user's video is attached with `attachVideo(userId, quality)` and detached with `detachVideo(userId)`.

**Step 4: Render peers when events arrive.** Rendering is driven by the `peer-video-state-change` event. The handler takes `action` and `userId` from the payload. A `'Start'` action attaches the video at 360p and appends the returned element to a container, and any other action detaches it.

```javascript
client.on('peer-video-state-change', async (payload) => {
  const { action, userId } = payload;
  if (action === 'Start') {
    const element = await stream.attachVideo(userId, VideoQuality.Video_360P);
    container.appendChild(element);
  } else {
    await stream.detachVideo(userId);
  }
});
```